**Q: Why would the tax-season-organizer skill ask me to upload a CSV when QuickBooks is already connected?**

That happens when the connector returns totals without payees. The skill in Anthropic's small-business plugin tries the live QuickBooks MCP connector first for vendor-level payment records. If individual payee records come back with name, amount and account category, Claude uses them directly. If the response holds only category-level totals, such as "Contract labor: USD 7,500" with no payee breakdown, the guide concludes that the connector does not support vendor-level queries on that account. Claude then asks you to export a Transaction List by Vendor report (QuickBooks → Reports → Expenses → Transaction List by Vendor, filtered to the tax year) and upload the CSV, since a 1099 list needs payee-level detail.